**Did Anthropic's GSA discount on Claude apply through cloud providers from the day it was announced?**

Not on day one. When Anthropic announced its agreement with the General Services Administration (GSA) on October 27, 2026, the 40% government discount applied to agencies buying directly from Anthropic. Anthropic said the discount would apply to purchases made through cloud providers in the coming months. So an agency that wanted 40% off Claude Enterprise, Claude for Government, or the Claude API at announcement had to buy from Anthropic itself.